**Q: I've been through a couple of monolith breakups, and the hard part was always the upfront analysis. Does Anthropic's guidance on agentic coding tools acknowledge that?**

A: Yes. Anthropic's Code Modernization Playbook says that architectural transformation requires careful analysis of the existing code to identify three things: service boundaries, shared data dependencies and transaction boundaries. It describes modern development teams using agentic coding solutions to break up monolithic applications into microservices, which can be developed, deployed and scaled independently. The playbook calls this use case architecture transformation and lists it among four use cases for tools like Claude Code.